**Legacy ZDR has no single rule for Covered Models**

Under Legacy ZDR (legacy zero data retention), access to a Covered Model depends on which model is requested. Covered Models are the Claude models that normally require 30-day data retention.

| Model | Use under Legacy ZDR |
|---|---|
| Claude Opus 5.6 | Only if the organization is eligible |
| Claude Fable 5, 5.1, 5.2 | Unavailable unless Anthropic expressly authorizes it |
| Claude Mythos 5, 5.1, 5.2 | Unavailable unless Anthropic expressly authorizes it |

Having a Legacy ZDR arrangement is therefore not enough, by itself, for any of these models.